Where a platform puts its instructions decides whether a customer's team reads them directly. Text added to a user message shows up, next to Claude's responses and the tool calls with their results. On Claude Platform, the system prompt stays out, as do tool definitions, MCP server definitions, and output schemas. These rules describe Transcripts, the readable copies of prompts and responses in Enterprise Frontier Safeguards (EFS). A customer holding the bucket and sending requests might infer added text anyway, so secrets should stay out of it.